**Q: My app keeps attaching the same technical manuals to every Claude request, which feels wasteful. Does the Anthropic API have a better way?**

Yes, the Files API addresses this. Announced in public beta on May 22, 2025, it lets developers upload documents once and then reference them repeatedly across conversations, instead of managing file uploads in every request. Anthropic says this streamlines development workflows, particularly for applications that work with large document sets such as knowledge bases, technical documentation or datasets. In your case, you would upload the manuals once through the Files API and refer to them in later conversations.